An administrator reading LLM gateway logs for Claude Desktop on 3P traffic may find `tool_reference` content blocks, deferred tool loading, and an `anthropic-beta` header that includes `tool-search-tool-2025-10-19`. These three additions come from one feature, MCP tool search, which loads MCP tool schemas when needed instead of inlining them all in the context window. Sessions add them while the feature is on, and together they form the tool-search request shape.